Leak response for a Compliance Access Key or an Admin API key has three parts. Delete the key immediately. Audit the Activity Feed of the Claude Compliance API for `compliance_api_accessed` activities by the compromised key. Rotate any downstream credentials that the key could reach. Read the audit result with care: some Compliance API calls leave no activity in the feed, successful ones included, so finding nothing does not establish that the key went unused.